To hold the Anthropic CLI (`ant`) at a fixed version on Linux, WSL or macOS, pass the version to the shell at the end of the install pipeline, replacing `X.Y.Z` with the release wanted:

```sh
curl -fsSL https://platform.claude.com/install/ant.sh | sh -s X.Y.Z
```

Ending with bare `sh` fetches the latest release, and repeating that form later is how an upgrade is done. The `ant.sh` script's latest-release install runs without sudo.